A solo developer built a meeting-notes summarizer on the Claude API and checks its output by skimming a few summaries. He trimmed the prompt, it seems quicker, and he wants to call the change done. The `/claude-api latency-optimize` workflow won't call it a win, because the project has no eval, a scored test of answer quality, and so the effect on the summaries can't be checked.

When no eval exists, the workflow skips its question about how much quality can drop and says instead: "No eval, so quality can't be checked. I'll label results 'quality not checked'." Timing runs he approves can still show whether the wait fell, but those results carry the label "quality not checked" and the changes remain proposals. A change counts as a win only when an eval shows quality held and a measurement shows the wait fell on this workload.